A museum's screening service judges text in well under a second but takes longer with exhibit catalogs, and its developer wants a short wait for one and a long wait for the other. Inference hooks, the Claude Enterprise feature that holds requests for a verdict from the organization's AI security server, has a separate timeout for each.

**Prompt verdict timeout (ms)** accepts 1 to 10,000ms and defaults to 5,000ms. **File verdict timeout (ms)**, part of the beta file checks, has the same range and defaults to 10,000ms. Each budget spans the entire exchange, and for files that includes sending the file frame, the message describing the upload. A verdict slower than the budget counts as an unreachable server.

The developer sets the prompt timeout to the lowest value the service can reliably meet, and leaves room for transmission in the file timeout.